**No upload choice for skills on a Team or Enterprise plan**

Custom skills are uploaded to your own account through claude.ai or the Claude desktop app. Members of Team and Enterprise plans face extra conditions, and a missing upload choice can mean an organization setting is blocking uploads. Skills need to be turned on, and the organization has to allow members to add their own. Ask an Owner to change the setting. The toggle that must be on is **User-created skills** or **Members can create plugins**.